A message box in Claude that lets the user pick between **Chat** and **Cowork** signals that the account lacks the version of Claude in which those two are combined. That combined version is called the unified Claude experience. The signal matters to a developer testing an MCP App, because the check for side panel access (whether the app's UI can open in a panel beside the conversation) is done in a conversation that has it.